**`"onFailure": "block"` for `mcp_tool` hooks in Claude Code**

`"onFailure": "block"` is a hook option in Claude Code, Anthropic's agentic coding tool. With it set, a hook whose call fails blocks the action. Command hooks and HTTP hooks support the option, and Claude Code 2.1.328 added it for `mcp_tool` hooks (MCP tool hooks), where it works in the same way.

```json
"onFailure": "block"
```